**Why not build a new Claude client for each web request in Java?**

A server that constructs a fresh client inside every request handler also creates a fresh connection pool and fresh thread pools each time, because each Anthropic Java SDK client has its own. Sharing those pools between requests is more efficient. The guidance is to keep exactly one client in the application, for example a single `AnthropicClient`, and have all handlers send their Claude API calls through it rather than calling `AnthropicOkHttpClient.builder()` or `fromEnv()` repeatedly.